**How to run the Managed Agents quickstart of the Anthropic Terraform provider**

The Claude Managed Agents `quickstart` example in the `anthropics/terraform-provider-anthropic` repository creates an environment and an agent. It lives in `examples/managed-agents/quickstart/`. The provider is beta pre-release software, and later changes may require updates to a configuration.

1. Set up a credential before anything else. This example needs an API key or profile for the target workspace.
2. Find your organization ID. The command `ant auth status` shows it.
3. Change into the example's directory, export the ID as `TF_VAR_organization_id`, and run Terraform:

```bash
cd examples/managed-agents/quickstart
export TF_VAR_organization_id="<organization ID>" # `ant auth status` shows it
terraform init
terraform apply
```

`terraform init` installs the provider from the Terraform Registry for any configuration that uses `source = "anthropics/anthropic"`. `terraform apply` then creates what the configuration describes.

The same sequence works for other examples when you change the directory. For an agent that runs on a cron schedule, use the `scheduled-deployment` example under `examples/managed-agents/`. The `bedrock` example is the exception on variables, because it takes AWS variables instead of `organization_id`.

One warning from the examples README applies to every run: Terraform state and saved plans contain your configuration in plain text. State is Terraform's record of what it manages, and a saved plan is a stored set of proposed changes. The README points to guidance titled "Keep state and plans safe".